**Where does "Link your Claude organization" send the user?**

*I've done the sign-in button before, pointing at `/auth/claude`. Now adding Linked billing. Same href?*

Anthropic's sample uses a different one. The Linked billing button in Claude Platform OAuth (beta) points to the route on your own back end that starts the approval, and the sample path is `/claude/billing/link`:

```html
<a class="claude-button" href="/claude/billing/link">
  <!-- inline Claude logo SVG -->
  Link your Claude organization
</a>
```

The `/auth/claude` path you used earlier is the sample route for starting a sign-in, which is a different job. Both paths live on your server, so set the billing button's `href` to wherever your application begins the approval.